**I lean on an AI assistant for most of my coding these days. Before I open my first pull request to an MCP repository, is there a rule about that?**

There is. The Model Context Protocol (MCP) project has an AI Contribution Policy, which sets out the rules for using AI when contributing to the project. It is one of the standing policies that apply to everyone who takes part in MCP, whether in meetings, on Discord, or in any repository under the `modelcontextprotocol` GitHub organization. Read the AI Contribution Policy before you submit AI-assisted work, since that policy is where the specific rules are defined.